**Q: In anthropics/claude-code-playground, `claude-code/workflows/` is one folder per person or workflow, and each folder is supposed to stand on its own. Right?**

Yes. The directory collects end-to-end personal Claude Code setups, and each person or workflow gets its own folder, following a pattern like this:

```
workflows/<name>/
```

Two rules apply to every entry. It follows the repository's `_template/README.md`, the template that the other Claude Code setup entries use too. It also should be runnable from its folder alone, or, failing that, at least reproducible from what the folder contains. Reproducible is the minimum bar, so an entry may not run directly, but its folder should hold enough to recreate the setup.